Sending a message to everyone in a Claude for Government tenant, or only to the people in one organization, starts with collecting their addresses. A tenant administrator can get a list that covers the entire tenant and a list for every individual organization, with deactivated users excluded. The way to reach these lists is to open the Organizations page and click **Copy user email addresses** at the top.